An auction house wants to update its Claude add-ons on sale day, and the developer notices that changes arrive on different schedules depending on who ships them.

For an unpinned, organization-owned Claude Enterprise plugin with content scanning on, the origin of a new version determines when members are served it:

| Origin | Result |
| --- | --- |
| Uploaded through the Plugins API | Normally served at once |
| Saved in claude.ai or stored by a Git synchronization | Might wait for its content scan, leaving the served version unchanged; otherwise served at once |
| Published into the plugin by a member or an administrator | Served and pinned when the publish goes through |

Immediate serving carries a risk on sale day. A version served at once can leave members without the plugin during its scan, and also after a failed scan.